**Code review: adding strict tool use to a Claude tool definition**

The change below tries to enable strict tool use in the Messages API, which makes Claude's tool input match the tool's schema.

```json
{
  "name": "queue_stamp_request",
  "description": "Queues a drawing set for a professional engineer's stamp.",
  "input_schema": {
    "type": "object",
    "strict": true,
    "properties": {
      "drawing_set_id": {"type": "string"},
      "revision": {"type": "integer"}
    },
    "required": ["drawing_set_id", "revision"]
  }
}
```

**Comment 1: the flag is misplaced.** Move `"strict": true` out of `input_schema` and up to the top level of the tool definition, next to `name`, `description` and `input_schema`.

**Comment 2: a required setting is absent.** Add `"additionalProperties": false` after `required`. It stops the input from carrying fields that the schema doesn't name. Strict needs it on every object, so any object added later must have it too.

**Comment 3: generate the schema.** Our Python backend validates calls with the Pydantic class `StampRequest`, so derive the schema from that class (`# ...` marks omitted code):

```python
class StampRequest(BaseModel):
    model_config = {"extra": "forbid"}
    # ...
stamp_tool = {
    # ...
    "input_schema": StampRequest.model_json_schema(),
    "strict": True,
}
stamp_request = StampRequest.model_validate(call.input)
```

The last line checks `call.input`, the input Claude wrote, against the class that produced the schema. The `"extra": "forbid"` setting also resolves comment 2 for this object.

**Comment 4: a standing rule for strict schemas.** As of October 2026, compiled schemas don't receive the same protections for protected health information (PHI) that prompts and responses do. PHI must stay out of property names, `enum` values, `const` values and `pattern` expressions. Nothing in this change breaks that rule.